`authorization_token` and `vault_ids` carry two different credentials in a Claude Managed Agents GitHub session. The `authorization_token` field sits on the `github_repository` resource and is the repository clone token. The `vault_ids` argument attaches a vault, the store containing the GitHub MCP OAuth credential. The clone token does not authenticate the MCP server. Both appear in this Python SDK call:

```python
import os

session = client.beta.sessions.create(
    agent=agent.id,
    environment_id=env_id,
    vault_ids=[vault_id],  # GitHub MCP OAuth credential
    resources=[{
        "type": "github_repository",
        "url": "https://github.com/owner/repo",
        "authorization_token": os.environ["GITHUB_TOKEN"],  # clone token
    }],
)
```